**My data is scattered: a login-only customer health dashboard with no connector, Drive folders, and Slack. Do I need three separate requests?**

One delegation in Claude Cowork can cover all three. Sign in to the dashboard yourself, since Claude can't, then ask:

"Open the customer health dashboard in Chrome, pull every account showing yellow or red, and for each one, pull the past 30 days of activity from the customer's folder in Drive and recent threads in #customer-success in Slack. Build a one-page summary I can review before my Friday call."

Claude passes the browser steps to Claude in Chrome, which reads and navigates websites, and takes the account data back. It then gathers the supporting context from Drive and Slack and builds the summary in your folder.